**Same Slack channel, new ID, deleted memory not restored**

When a familiar Slack channel turns up in Claude Tag with a new ID, no settings of its own, and none of its deleted memory, one sequence explains it: the channel inherited "on", such as from its workspace, and a mention of Claude set it up again. Had it inherited "off", Claude would have stayed off. This follows channel removal, which strips the channel's own settings but never alters the value it inherits. The Claude Tag API that performs removals is in beta and serves only Claude Enterprise organizations.